After saving a Vercel token for Claude, an IT administrator named Dana wonders whether she has to write out instructions explaining how Vercel's API requests work. She has already opened a blank document to start drafting them.

Anthropic's plugin marketplace has a Vercel plugin for this purpose. In Claude Tag, the Vercel connector holds the credential Claude uses to reach Vercel's HTTP API, and it should be paired with the Vercel plugin so that Claude knows how to call the API. Dana adds the plugin on the Skills and plugins tab of the Claude Tag admin settings, at `https://claude.ai/admin-settings/claude-tag?access=plugins`. That tab is separate from the Claude's connectors tab where she saved the token. The connector lets Claude check deployment status and logs in channels where it is on, and the plugin is its companion.